An HTML quality control (QC) report with UMAP visualization, a filtered h5ad file, and a metrics CSV of cells retained versus filtered are the three outputs requested in an example prompt that Anthropic gives for life science teams. The input is a file named `raw_feature_matrix.h5`. Filtering uses what the prompt calls standard thresholds: at least 200 genes per cell, at most 6,000 genes per cell, and at most 15% mitochondrial content. The prompt tells Claude to do this work with the scRNA-qc skill.